**What a progress update shows, costs and carries forward**

Progress update blocks (Claude API beta) expose a summary of the note that a supported model such as Claude Sonnet 5.5 wrote before a tool call. The summary is normally a sentence or two, but its length is not something to depend on. Billing follows the original: the note counts in `usage.output_tokens` at full length and stays out of `thinking_tokens`. When the block is sent back in a later request, Claude receives the complete note.